**My repo has both a `plugin.json` and a `marketplace.json`. I remember `claude plugin validate` only checking the marketplace. Still true?**

That was the behavior before Claude Code v2.1.289, when a directory holding both files was validated only as a marketplace. From v2.1.289, the validator reads both.

The path you pass decides what gets read: `.claude-plugin/plugin.json` for a plugin directory, `.claude-plugin/marketplace.json` for a marketplace directory, and the two together when the directory contains both.

When validating a marketplace, problems inside a listed plugin's own manifest are prefixed with that entry's index, so you can tell which plugin is at fault:

```text
plugins[1] plugin.json → json: ...
```